Twenty-four test cases back an insurance claim classifier built on the Claude API. A cheaper configuration scored 22 where the previous one scored 21, and the developer is tempted to ship it to production on that result.

One case of difference settles nothing, in either direction. A decision to keep or revert a cost change should never rest on a one-case swing. The developer repeats the trials, within the approved measurement budget, until the difference clears the noise between runs.

Two standards apply. For deciding on a single lever, a smaller project eval such as this one is acceptable, provided trials are repeated. For the production cutover, the published bar is around fifty cases and at least five trials per configuration. The 24-case set can therefore guide which changes to keep, but it needs to grow before the final switch.